**Tool call frame: what each verdict triggers**

A tool call frame asks an AI security server to rule on the tool calls in a response, and every Inference hooks verdict rule applies to it unchanged. With `allow`, the tool calls run and the response continues. With `deny`, all of them stop and the response ends with the same error as a denied prompt, including the server's `deny_reason`. Text that was delivered before the first tool call is not taken back. Inference hooks are available only to Claude Enterprise organizations.